**Which Claude model do I pick if I want to send it screenshots? Is there a vision variant?**

You won't find a separate vision variant, because image input is available on every Claude model. Claude Opus 5.6 (`claude-opus-5-6`), Claude Sonnet 5.6 (`claude-sonnet-5-6`) and Claude Haiku 5.5 (`claude-haiku-5-5`) all accept images under their ordinary model IDs. Choose the model on whatever grounds you normally would, then put your screenshot in an `image` content block in the user message.

The thing that does vary is the platform. On the Claude API an image can be base64 data in the request body, a URL, or a `file_id` from the Files API. Amazon Bedrock and Claude Models on Google Cloud (Google managed) take base64 only.